Up to 10,000 seats per organization could be covered by an Anthropic offer scheduled for June 2 to July 2, 2026, subject to terms. Within that limit, each eligible new user of Claude Code or Claude Cowork on a usage-based Claude Enterprise plan could receive $1,000 in usage credits. The seat cap and the dates were those of the Claude Enterprise per-seat activation credits promotion.